**5-minute vs 1-hour cache on the Claude API: what does each cost, and when do I break even?**

Storing content in Claude's prompt cache is called a cache write, and its price depends on how long the cache stays valid. A 5-minute write costs 1.25x the model's base input price. A 1-hour write costs 2x.

The 5-minute cache saves money after a single read, meaning one later request that retrieves the stored content. The 1-hour cache needs two reads before it saves money.

As an example, Claude Opus 5.6 has a base input price of $4 per million tokens. Its 5-minute writes cost $5 per million tokens and its 1-hour writes cost $8.